**What changes in the request that returns a tool result?**

Only the conversation changes between asking Claude for something and reporting the tool's output in Anthropic's minimal Python example. The follow-up keeps `model="claude-opus-5-6"` and `max_tokens=1024`. It passes `tools=tools` again, although the tool has already run, and it repeats `tool_choice={"type": "auto", "disable_parallel_tool_use": True}`. The `messages` argument alone is different, gaining Claude's earlier response and the `tool_result` message. This is how both `client.messages.create` calls are written in Ring 1 of the Claude tool-using agent tutorial.